**My understanding is that the SWBAT bullets in an ELA plan from k12-lesson-plan-creation come straight from the Learning Commons Knowledge Graph. Is that right?**

Yes, provided the graph is connected and has sub-skill data for the standard. For English Language Arts lessons, the `k12-lesson-plan-creation` skill in Anthropic's k12-teacher-skills repository makes this call with the identifier of the chosen standard:

```
find_learning_components_from_standard(caseIdentifierUUID)
```

Claude is instructed to extract up to 5 sub-skill descriptions from the result, if available, and use them directly as the SWBAT bullets in Section 2 of the lesson plan. Anything else the call returns is discarded, so no more than five of the graph's sub-skill descriptions carry into the plan.